A contractor helping a podcast startup build its transcript search runs Claude Code on his personal Max plan and brainstorms in the Claude desktop app. The startup has a no-storage agreement with Anthropic, and its founder asks whether the contractor's work is included.

It is not. Legacy zero data retention (Legacy ZDR), the arrangement in which Anthropic does not store prompts or responses at rest after the API response is returned (except to comply with law or combat misuse), excludes Claude consumer products: the Free, Pro, Max, and Ultra plans. The exclusion holds when customers on those plans use Claude's web, desktop, or mobile apps, and also when they use Claude Code.

For the coding work, Legacy ZDR applies when Claude Code is used with API keys from a Commercial organization, one under Anthropic's Commercial Terms of Service. The contractor could use keys from the startup's ZDR-enabled Commercial organization.